**How many files, and how large, Claude can send to an app**

Ten files and 500 MB combined is the most that one send can carry from a Claude chat or from Claude Code on the web, where each attached file may be as large as 400 MB. Eight files, with 500 MB allowed per file, is the ceiling in Claude Code running on your computer. The receiving app may be stricter, with a smaller size cap or a restricted set of file types. These are the sending limits of file transfers with connectors, a beta feature.